**Q: My understanding is that HR's benchmarking has to happen before we make an offer to someone overseas, not just before they start. Does Anthropic's international-expansion skill agree?**

Yes. The international-expansion skill in the employment-legal plugin marks HR/Total Rewards as required before an offer is made. HR's tasks are benefits benchmarking, compensation benchmarking against the local market, and confirming which benefits are mandatory and which are supplemental.

Legal asks HR which benefits are legally mandatory in the country and which are market-standard. The stated reason is that the company does not want to accidentally promise more than required or less than market. Legal also asks whether the standard equity package is competitive in that market, or whether local practice differs significantly.